**Setting the reply language with `system` (Python SDK)**

In the Python SDK, `system` holds the system prompt of a Messages API call, and a language instruction placed there fixes Claude's response language. This request to `claude-opus-5-6` sends an English question and instructs the model to answer in French:

```python
client = anthropic.Anthropic()

message = client.messages.create(
    model="claude-opus-5-6",
    max_tokens=1024,
    system="Always respond in French, regardless of the language the user writes in.",
    messages=[{"role": "user", "content": "How do I reset my password?"}],
)

print(message.content)
```